B2B brands that sell through sales reps are the intended users of a Shopify app that, by the account of its Claude marketplace listing, works out commission on every order. That app is called Velocity. Its plugin for Claude carries the name Velocity for Shopify, and the listing for the plugin is where the claim about per-order commission calculation is made.